Code that executes as you deserves a security and trust review first, and that describes everything a Claude Code plugin runs. The activity isn't limited to moments when you call on the plugin: hooks trigger whenever their lifecycle events occur, and any MCP servers it defines run next to every session in which it is enabled. Do the review before installing the plugin.